Upload skill is the manual way to add a custom Skill in Claude, and it serves as the fallback when a skill created through conversation with Claude doesn't show up in the Skills list. Download the file that Claude created. Then go to Customize > Skills, which opens from the left sidebar, click Add, and choose Upload skill to bring the file in.